In Claude for Financial Advisors, Anthropic's plugin of advisor workflows for Claude Cowork, the `/pre-meeting` skill seeks the advisor's agreement on exactly two actions. The first is saving a portfolio to the analytics platform, which the skill numbers as data source 8. The second is running a report on a report-only portfolio system, which falls under data source 2. The skill's instructions also state that nothing is saved unless the advisor has agreed to it.